`make reset` wipes all agent state in Anthropic's archived Long-Horizon Coding Agent Demo so that work can start fresh.

```bash
make reset
```

It does five things. It deletes the `agent-runtime` branch both locally and remotely, which removes all generated code. It closes every open issue carrying the `agent-building` label. It clears SSM parameters. It empties the screenshots and previews S3 buckets. It invalidates CloudFront caches so that stale content is purged. Afterwards, creating a new GitHub issue and adding a reaction triggers a fresh build.